"We accepted the terms yesterday, so why do our workspaces still show standard retention?" asks the lead developer of a restaurant inventory app that uses the Claude API. The team had planned one workspace for eligible business customers and another for everyone else.

The likely cause is that the organization lacks Legacy ZDR, where ZDR stands for zero data retention. On Claude Platform, an organization without Legacy ZDR has standard data retention in its workspaces, and accepting the Platform Zero Data Retention terms does not change that by itself. Splitting traffic by workspace depends on having Legacy ZDR.

The developer can verify this by viewing a new workspace's setting on the Data retention page in the Claude Console (platform.claude.com/data-controls/retention). If Legacy ZDR is missing, he should ask the Anthropic account team about getting it before he separates eligible customers' traffic from the rest.